# Glossary: Terms for Claude API Cost Work

**Resent context.** The input that an agentic task on the Claude API includes in each request: the system prompt, the tool definitions and every prior turn. Because this history grows by one turn each time and is sent whole, the cost of a task climbs with roughly the square of its turn count.

**Prompt caching.** A Claude API feature that changes the price of resent context. The conversation is still transmitted in full, and the portion already cached is billed at a lower rate than base input.

**Cache-read rate.** The lower rate that applies to cached input. It is a small fraction of base input, and the fraction differs between Claude models, so a calculation needs the value for the specific model in use.

**Savings ceiling.** The most that one cost lever could save on a given workload. It is a planning number, and the measured result comes later.

**Pricing multiplier.** A factor such as a cache write rate or the batch discount that feeds into a savings ceiling. A quoted multiplier is current only as of the time it was written down, so confirm it on the Pricing page before computing a ceiling.

**Validation pass.** A run that exercises the model to check what one lever did to cost and quality. It spends API money like any other traffic.

**Measurement budget.** A single approved amount that covers the baseline and the validation passes together. The alternative is to approve each run separately beforehand, with its expected cost stated.